Before creating another agent in Claude Managed Agents, you may want to check what is already there. Take the URL you would `POST` a JSON agent definition to, leave out the body and send a `GET` instead. That request to `/v1/agents` lists your agents. The feature is in beta, so the `managed-agents-2026-04-01` header stays on the cURL command with the other common headers.

```bash
curl https://api.anthropic.com/v1/agents \
  -H "Content-Type: application/json" \
  -H "x-api-key: $ANTHROPIC_API_KEY" \
  -H "anthropic-version: 2026-10-21" \
  -H "anthropic-beta: managed-agents-2026-04-01"
```